`mcp_directory_server_updated` is the Claude Compliance API activity recording that the organization changed its MCP directory listing, and it is returned by `GET /v1/compliance/activities`. The `action` field says what changed. It takes one of seven values: `edited`, `submitted`, `pending_edit_discarded`, `credential_set`, `credential_rotated`, `credential_cleared` or `unspecified`. The list is not final, because values may be added over time.